Usage and cost from the last few hours can be missing from `user_usage_report` and `user_cost_report` in the Claude Enterprise Analytics API. The reason is that some very recent activity hasn't yet been tied to a user or a product. It gets its product, and its user if there is one, when a later data refresh runs. In the meantime, a cost or usage report grouped by `product` shows it in the rows reserved for anything without a known product, which carry `product: null`.